Developers on AWS, Google Cloud, Microsoft Foundry, or the Claude API can all reach Claude Fable 5.2. On AWS there are two routes, Claude Platform on AWS and Amazon Bedrock. Google Cloud has two as well, Anthropic managed and Google managed. Claude in Microsoft Foundry serves it on Anthropic infrastructure, and the Claude API opens it to every customer. Bedrock uses an inference profile ID, while each of the other platforms names the model `claude-fable-5-2`.